An engineering director wants a running record of the time and tokens spent on each stage of a language migration. The survey build prompt in Anthropic's Claude Code Migration Kit (`05-survey-build.md`) tells Claude to append one timestamped line for the step to `migration/cost-log.tsv`. If the file is absent, Claude creates it with this header:

```
step\ttimestamp\twall_clock_min\ttokens\tsubagents\tmodel
```

Rows are plain tab-separated values with no `key=` prefixes. They carry real values where available and `unknown` where not. The prompt gives this example of a valid row:

```
3	2026-06-11T14:02Z	21	2035336	35	claude-sonnet-4-6
```

The step number and values vary from one entry to another, but the format does not, so he can read every line against the same six columns.